**Q: I selected "No drop" for quality, then saw `/claude-api latency-optimize` planning to test a lower effort level. Did it ignore my answer?**

It followed your answer. "No drop" is a filter on results and places no restriction on the list of experiments. Every latency change that fits is tested, including ones that might score lower. The limit takes effect afterward: a change is kept only if it scores at least as well as today's setup on your project's eval, allowing for normal run-to-run noise. If lower effort holds its score on your Claude workload and the measured wait falls, it stays; if the score falls, it's out. To rule out a change entirely, name it as off limits in the free-text answer to the restriction questions.